**Q: `claude plugin install ...` gives me `claude: command not found`. Did I get the plugin syntax wrong?**

The plugin command isn't the cause. Your shell can't locate the `claude` binary at all, so Claude Code never gets far enough to read the plugin arguments.

Windows words the same failure differently. You'd see either `'claude' is not recognized as the name of a cmdlet` or `'claude' is not recognized as an internal or external command`.

In every case the fix starts with your PATH. Verify it so the shell can find `claude`, and after that retry the plugin command you originally ran, such as `claude plugin install <plugin>@<marketplace>`.